`expires_at` is the Claude Files API response field that gives a file's expiry time. When the request goes through `client.files` in the TypeScript SDK with no beta header, a file that has no expiry shows `expires_at` as `null`. The behavior differs for requests that still send the `files-api-2025-04-14` beta header: those receive `expires_at` only if an expiry was set on the file.